An energy-regulation newsletter drafts its digests of new rules with Claude through the Claude API. The editor asks the developer for two numbers per draft: how much of the expert's version it covers, and how closely it follows the expert's phrasing. So far the developer counts shared keywords in a spreadsheet.

Two established metrics match the two requests, and both need reference summaries to compare against.

ROUGE scores measure the overlap between the generated summary and an expert-created reference summary. They focus primarily on recall, which makes them useful for evaluating content coverage.

BLEU scores measure the precision of n-gram matches, meaning matching short sequences of words, between the generated summary and reference summaries. BLEU was originally developed for machine translation but can be adapted for summarization. A higher score indicates phrases and terminology similar to the reference.

The editor's coverage number comes from ROUGE, and the phrasing number from BLEU.